**How to prepare for Parts 4 to 6 of the ai-governance-legal setup interview**

The AI governance plugin in Anthropic's claude-for-legal repository learns a team's practice through an interview started with this command:

```
/ai-governance-legal:cold-start-interview
```

These steps gather most of what Parts 4 to 6 ask for.

1. **Know your team's shape.** Part 4 (about 2 minutes) asks for the number of people working on AI governance and where the function lives: a dedicated AI ethics or responsible AI group, or legal, privacy or security. Be ready to say who owns AI vendor relationships (legal, procurement or IT) and whether AI risk belongs to a CISO, CPO or equivalent.

2. **Recall the last year and your public promises.** The same part asks whether any AI matter was escalated to the board or C-suite in the last year. It then asks about voluntary AI commitments you have signed, industry standards you have adopted, and any customer-facing AI principles page, AI transparency report or public AI principles.

3. **Collect whichever seed documents exist.** Seed documents are the company's own materials that Claude reads in Part 5 (3-4 minutes). There are five kinds: an AI or acceptable use policy; a prior AI impact or risk assessment, even a rough one; key vendor AI agreements or AI addenda; a model inventory or AI system register, even a spreadsheet; and an allowlist or blocklist of approved or prohibited tools, or a tiered approved vendor list.

4. **Find your locations.** Part 6 (about 1 minute) asks where you save completed AI impact assessments (AIAs), triage results and vendor AI reviews, and where the actual policy document is, so that Claude can read it and suggest edits when drift from it is found. It also asks whether output files follow a naming convention, for example `AIA_UseCase_YYYY-MM-DD`, or are named ad hoc.